# Questions and answers: customer-owned storage on Google Cloud's Agent Platform

**What is the `storage` field in Google-managed data controls?**
It is the customer-owned storage control of a Claude API user profile: the end customer's Cloud Storage bucket that is set for each region of Claude on Google Cloud's Agent Platform. When its `type` is `disabled`, the control is off and has no buckets. When it is `enabled`, at least one region has a bucket.

**Which headers does reading it take?**
The endpoint `GET /v1/user_profiles/{user_profile_id}/providers/google/data_controls` is in beta and requires `anthropic-beta: google-managed-data-controls-2026-09-01`. The headers `anthropic-version` and `anthropic-workspace-id` are accepted and optional.

**Why is a region missing from the response?**
That depends on the map. A region without a bucket is left out of `buckets`. A region that your organization is not offered may have no entry in `status`.

**How do `not_configured` and `pending` differ?**
A `not_configured` region has no bucket set. A `pending` region has a configured bucket and is verifying it.

**Does an empty `failed_checks` array on a `pending` region mean verification is finished?**
No. The array lists the checks that failed in the latest reported verification attempt, and it is empty when none has failed. The region is still verifying for as long as its status is `pending`.

**I configured a new bucket. Why does `effective_bucket` show the old one?**
That field reports the bucket that the region applies now, and it stays on the previous bucket while the replacement is `pending` or `failed`. It contains the Cloud Storage `bucket_name` and the `project_number`, a decimal string. A region that applies no bucket returns `null`.